**Q: curl auth for Create External Storage on Claude Platform on AWS: same `Authorization: Bearer $ANTHROPIC_API_KEY` header as usual?**

No. On Claude Platform on AWS, the curl request to this beta endpoint is signed with AWS SigV4 (Signature Version 4) using your AWS credentials, and it names a workspace in a header:

```bash
curl https://aws-external-anthropic.$AWS_REGION.api.aws/v1/organizations/external_storage \
    -H 'Content-Type: application/json' \
    -H 'anthropic-version: 2026-10-21' \
    -H 'anthropic-beta: efs-2026-10-01' \
    --aws-sigv4 "aws:amz:$AWS_REGION:aws-external-anthropic" \
    --user "$AWS_ACCESS_KEY_ID:$AWS_SECRET_ACCESS_KEY" \
    -H "x-amz-security-token: $AWS_SESSION_TOKEN" \
    -H "anthropic-workspace-id: $ANTHROPIC_AWS_WORKSPACE_ID" \
    -d '{
          "provider_config": {
            "account_id": "111122223333",
            "bucket_name": "acme-safety-retention",
            "region": "us-east-1",
            "type": "aws"
          },
          "user_profile_id": "uprof_01SDCCSbTxrXDpWc1phhtcfK"
        }'
```

`--user` passes the access key ID and secret, `x-amz-security-token` carries the session token, and `anthropic-workspace-id` carries the workspace ID.